# Code review: a Claude Code model allowlist that permits too much

An administrator wants developers on Opus 5 and Sonnet 5, with no later release of either, and commits this to the project file `.claude/settings.json`:

```json
{
  "availableModels": ["claude-opus-5", "claude-sonnet-5"]
}
```

**Comment 1: right key.** `availableModels` is an array of model aliases or IDs that limits what users can select for the main session, subagents, skills and the advisor. When it is unset, every model is available.

**Comment 2: wrong file for enforcement.** The key is legal in any settings file, but an organization enforces it through managed settings, the settings that the organization deploys. From there, Claude Code applies the list to `/model`, to `--model` and to the `model` key in a developer's own files.

**Comment 3: later versions get through.** By default, an ID entry also permits later versions that extend it, so `"claude-opus-5"` lets in Opus 5.5. There are two remedies: `deniedModels` blocks a specific version, and `availableModelsMatch` makes every ID entry permit only the version it names. Both are managed-only and require Claude Code v2.1.283 or later.

**Comment 4: the Default option.** Under the default prefix matching, the Default option can still resolve to a model that isn't on the list. Anyone who keeps prefix matching should use `enforceAvailableModels` to restrict it.

**Requested change.** The goal covers all later releases, so move the list to `managed-settings.json` and switch to exact matching:

```json
{
  "availableModels": ["claude-opus-5", "claude-sonnet-5"],
  "availableModelsMatch": "exact"
}
```